For a crop-advice app on Claude Sonnet 4.6, a developer pastes in an old snippet that caps the model's reasoning at a set number of tokens, then wonders whether new code should be built on it:

```json
"thinking": {"type": "enabled", "budget_tokens": 8000}
```

That snippet turns on extended thinking in the Claude Messages API, where Claude thinks against a token budget. With type `"enabled"`, `budget_tokens` is mandatory, while `display` and the beta field `block_binding` are optional.

Extended thinking is deprecated. Claude Sonnet 4.6 still accepts it, but it also accepts adaptive thinking, in which Claude decides whether and how much to think. On any model that takes both types, `"adaptive"` is the one to send, and it has no `budget_tokens` field:

```json
"thinking": {"type": "adaptive"}
```